Implementation after acceptance is the stage of SEP-3398 (accepted 2026-10-14) that concerns Model Context Protocol (MCP) SDK maintainers. They should begin implementing as soon as a SEP is accepted. Early implementations and prereleases should send ambiguities and interoperability findings back to the author, sponsor, relevant Working Groups, and Core Maintainers while changes are still possible. SDK implementations are not a condition for the SEP reaching Final status.